A user who asks Claude Code to validate TRES Finance balances without a DeBank key set up should see the run halt with a notice that the key is not configured, that it belongs in the plugin settings, and that one can be obtained at https://cloud.debank.com. Pasting the key into the conversation is not the intended route, since the instructions direct Claude to take `DEBANK_API_KEY` from plugin user config and never request it in chat. These rules come from the TRES Finance plugin's tres-asset-balance-validation skill.